**I keep hearing that thinking makes Claude "smarter." Can I trim the background material out of my prompts, then?**

Keep the background in. Thinking gives a model such as `claude-opus-5-6` room to work through a problem before it answers, but it adds no facts. With thinking on, Claude still has three things to draw from: your prompt, the results of any tools it calls, and its training. If an analysis depends on last quarter's figures and those figures appear in none of the three, extra reasoning won't produce them. Supply the information in the prompt or through a tool result, and thinking lets Claude test approaches and check results against it.